Version history for an agent's saved memories lives with Anthropic, but the files the agent touches during a self-hosted Claude Managed Agents session sit on your machine. For the session's duration you answer for those files, so setting permissions and keeping co-located sessions apart on a common filesystem fall to you. The local half is the working copy under `/mnt/memory/`, fetched by the Python, TypeScript or Go SDK worker (the `ant` CLI worker doesn't mount it); the hosted half is the memory store.